**`upstream.tls.ca_file`**

`upstream.tls.ca_file` names a certificate authority (CA) bundle that the MCP tunnel proxy on Claude Platform (research preview) uses to validate upstream TLS. It has no default. A related field, `upstream.tls.include_system_cas`, also trusts the system CA bundle and defaults to `false`. Any route with an `https://` upstream needs at least one of the two, and both may be set. Otherwise the proxy has no trust anchor for the upstream certificate.